Priya maintains an open-source Model Context Protocol (MCP) client. A contributor asks her to support a way of signing in that goes beyond the usual user consent screen, and she has found several blog posts describing different approaches. She wants the official definition and some working code to compare against.

The place to look is the GitHub repository modelcontextprotocol/ext-auth, at https://github.com/modelcontextprotocol/ext-auth. It holds the official MCP authorization extensions, which add authorization capabilities on top of the core MCP specification. Priya will find three kinds of material there: the source code, the specifications, and reference implementations. She can read the specification for the extension her contributor needs and check her own client's behavior against a reference implementation from the same repository.